Priya manages IT for a logistics firm that runs Claude Desktop on 3P. The firm's plugins bring their own MCP servers, and she wants to fix centrally which of those servers' tools may run. So far she has relied on a memo asking staff to click carefully.

The managed-configuration key for this is `orgPluginSettings`, shown as "Organization plugin settings". It is an array of objects, available since version 1.8089.0, and it locks tool permissions on the MCP servers that plugins provide.

```json
{
  "orgPluginSettings": [
    {
      "serverName": "fleet-tracker",
      "tools": [{ "toolName": "delete_route", "permission": "blocked" }]
    }
  ]
}
```

The order of the rollout matters. Priya should update all devices first, because an older version of the app ignores the list and enforces no locks at all. A warehouse laptop that missed the update would keep running `delete_route` without the lock.